**The log says `external` for our brand plugin**

*We keep our design system plugin in its own repo and pull it into the marketplace repo as a Git submodule. It never shows up in Claude Desktop on third-party (3P), and `main.log` has the plugin's name with the word `external`. What's it complaining about?*

The plugin has to live in the marketplace's own repository, so move it there. A design system is the set of brand and style templates that Claude follows for designs and slides, and its plugin folder must be in the same repository as the marketplace, not a Git submodule. After moving it, point `source` at that folder in `.claude-plugin/marketplace.json`:

```json
{
  "name": "acme-design-system",
  "source": "./acme-design-system"
}
```

That object is the plugin's entry in the `plugins` list.